# Recipe: a startup check that the configured model supports structured outputs

A Python service that extracts invoice data may read its model name from configuration. Structured outputs, the Claude Platform feature that makes a response follow a JSON schema sent with the request, support a specific set of models, so the service can verify the name when it starts.

```python
STRUCTURED_OUTPUT_MODELS = {
    # Fable
    "claude-fable-5-2", "claude-fable-5-1", "claude-fable-5",
    # Mythos
    "claude-mythos-5-2", "claude-mythos-5-1", "claude-mythos-5",
    "claude-mythos-preview",
    # 5.x Opus, Sonnet, Haiku
    "claude-opus-5-6", "claude-opus-5-5", "claude-opus-5",
    "claude-sonnet-5-6", "claude-sonnet-5-5", "claude-sonnet-5",
    "claude-haiku-5-5",
    # 4.x
    "claude-opus-4-8", "claude-opus-4-7", "claude-opus-4-6",
    "claude-opus-4-5-20251101",
    "claude-sonnet-4-6",
    "claude-haiku-4-5-20251001",
}


def check_model(name: str) -> str:
    if name not in STRUCTURED_OUTPUT_MODELS:
        raise ValueError(f"{name} is not in the structured outputs model list")
    return name
```

The set has three Fable models and four Mythos models, the extra one being `claude-mythos-preview`. The 5.x group contributes three Opus, three Sonnet and one Haiku model. From 4.x come four Opus models, one Sonnet and one Haiku.

For a default, the service can copy the settings of the standard invoice extraction example in the Anthropic Python SDK, which sends `model="claude-opus-5-6"` with `max_tokens=4096` to `client.messages.parse()`. The Pydantic schema in that example uses `float` for `total_amount`, `quantity` and `unit_price`. It uses `str` for `invoice_number`, `date`, `customer_name` and the `description` of each line item.